**Q: How does Praxis AI protect student identities and university course content when it uses Claude?**

Anthropic's case study says Amazon Bedrock enables Praxis AI to protect user privacy and institutional intellectual property (IP) in secure instance "vaults." It also lists enterprise-grade security controls: secure API authentication, single sign-on (SSO) authorization and protected data processing. CEO David James Clarke IV addressed both kinds of data directly: "All our student identity information is anonymized, and all institutional IP, including the content we use for retrieval-augmented generation, is protected." Retrieval-augmented generation means supplying the model with retrieved content to draw on when it answers.